# Decision guide: free-form text, JSON Schema, or Zod and Pydantic

A developer building on the Claude Agent SDK makes two choices about what an agent returns.

## Who consumes the answer?

**A person in a chat.** Keep the default. Agents reply in free-form text when no output format is set, and that works for conversation.

**Code.** Choose structured outputs, the feature that returns validated JSON in a shape you define. It fits whenever the result goes straight into application logic, a database or UI components as typed data.

## How should the shape be defined?

| Need | Approach |
|---|---|
| Validated JSON | Write a JSON Schema by hand |
| Full type safety in TypeScript | Define the schema with Zod |
| Full type safety in Python | Define the schema with Pydantic |

Zod and Pydantic are schema libraries that generate the JSON Schema for you and let you parse the response into a strongly typed object, with autocomplete and type checking. One caution applies to versions: the SDK validates schemas with JSON Schema draft-07 and rejects schemas that declare a newer version. Zod targets draft 2020-12 by default, so pass `target: "draft-7"` when converting:

```typescript
import { z } from "zod";

const FeaturePlan = z.object({
  feature_name: z.string(),
  summary: z.string()
});

const schema = z.toJSONSchema(FeaturePlan, { target: "draft-7" });
```

## Where does the schema go?

Whichever way it was produced, the JSON Schema is passed to `query()` as an option. The name follows the language: `outputFormat` in the TypeScript SDK and `output_format` in the Python SDK.